**Q: Homebrew user. Shortest way to get the MCP Registry publishing CLI?**

A single command installs it:

```bash
brew install mcp-publisher
```

`mcp-publisher` is the official CLI that creates, validates and publishes the `server.json` metadata file describing your MCP server to the MCP Registry, which is currently in preview. Homebrew is an alternative to downloading the pre-built binary from GitHub, so you need only one of the two methods. Once the install finishes, run `mcp-publisher --help`; output showing the usage line and the list of commands confirms that the tool is in place.